unsplash-chatbot is a Zoom Team Chat sample that searches for images through the Unsplash API and stores data in a database. The sample selection guide in the Zoom plugin for Claude recommends it in three situations: when you need to integrate external APIs, when you want database patterns, and when you need user preference storage.